# A handover conversation about a bucket marked Draining

Priya is taking over storage work from Tomas. Their Google Cloud bucket was customer-owned storage for Enterprise Frontier Safeguards (EFS, in beta), holding Sealed Safety Data in the company's own account.

**Priya:** The Claude Console says **Draining**. Are we done?

**Tomas:** That's the status after the last workspace detaches, `draining` in the Admin API. It can appear early and has no end date, so it can't be relied on. We've finished stage one of three, and the order matters because skipping ahead can lose data.

**Priya:** What's stage two?

**Tomas:** Proving that nothing new arrives. Send test requests with no sensitive data from each workspace, and repeat this until no new objects show up:

```bash
gcloud storage ls --recursive --long gs://acme-claude-retention/8a3f2c1e-5b7d-4e9a-a1c6-2f4e8d0b7c35/safeguards-data/slab/
```

**Priya:** And then I pull Anthropic's permissions?

**Tomas:** Not straight away. Stage three starts with stopping every pipeline that applies the setup file, because `terraform apply` puts Anthropic's grants back. Then you talk to our Anthropic account team and wait. Anthropic keeps needing access after its last write, to read what's stored and delete what has expired. When the team confirms that Anthropic has stopped using the bucket, remove only Anthropic's grants.

**Priya:** Would disabling the encryption key be a shortcut?

**Tomas:** It wouldn't end access. The accounts could still list and delete objects.